Before a Claude Managed Agents agent goes to production, its configuration can be checked against Anthropic's security guide in one of two ways. One is to read the guide line by line next to the agent's settings. The other, which Anthropic offers in place of that reading, gets the check done with a single command entered in Claude Code:

```
/claude-api managed-agents-secure
```